Model Context Protocol (MCP) working groups and interest groups have four participation levels. An Observer is anyone interested in following the group's work and gets read access, may attend meetings and has limited discussion participation. A Participant contributes actively to group discussions, can propose agenda items and can take part in async votes. A WG Member (working group member) is a sustained contributor with demonstrated expertise and is counted for quorum, in working groups only. A Lead, called a Facilitator in an interest group, provides operational leadership: this person sets the agenda, facilitates and escalates.